Before a sprint starts, the platform engineer at a property-management startup has two things to confirm. The plan is for a lower-cost model that schedules maintenance jobs to get planning help from a more capable model. Can that run where the company already calls Claude, and does it need switching on?

The feature is the advisor tool, which lets an executor model (the fast one doing the task) consult an advisor model mid-generation. Its status is beta on three platforms: the Claude API, Claude Platform on AWS, and Claude Models on Google Cloud (Anthropic managed).

Requests must carry the beta header `advisor-tool-2026-03-01`. With the Python SDK, the engineer calls `client.beta.messages.create` and passes the header through `betas`:

```python
betas=["advisor-tool-2026-03-01"]
```

The date is punctuated differently in the two identifiers: the header ends in `2026-03-01`, while the tool type is `advisor_20260301`.